After a "not found" reply, a developer at a restaurant group retypes the URL three times, convinced that a typo is keeping the kitchen managers' Claude course records out of the scheduling app. The path, `GET /v1/organizations/academy/enrollments`, is correct.

The Admin API's Claude Academy enrollments endpoint returns an identical 404 for two different causes, so the response alone can't tell them apart and both need checking:

1. The key is for a parent organization. The fix is a key created in claude.ai in the organization whose enrollments you want.
2. The organization has HIPAA readiness enabled. No fix exists, because the endpoint isn't available to that organization.

In the first case, the developer asks for an Enterprise Admin API key with the `read:academy` scope from the organization that the managers belong to. In the second, a new key changes nothing.